**Q: I refreshed Claude Code in `/usr/libexec/claude-desktop-ssh` but haven't touched the remote server in a while. One current program should be enough to connect, right?**

One isn't enough. With `sshHostProgramsPreinstalled` on, an SSH host needs a version of both preinstalled programs, the remote server and Claude Code, that the device's Claude Desktop accepts. A current Claude Code doesn't make up for a remote server that is too old, and the reverse holds too.

Without an accepted version of each, the device can't connect to the host, and it can't reach work that already runs there. Install both programs for each Claude Desktop release, beside the old versions that devices not yet updated still need.